**Q: We set `ANTHROPIC_BASE_URL` to our gateway for self-hosted Claude Managed Agents. Will the gateway see any session identifiers, and would that change on another provider?**

With the Claude API as the inference provider (the service that answers model calls), each model call carries up to three headers holding IDs that your server generated:

- `anthropic-managed-agents-session-id`
- `anthropic-managed-agents-agent-id`
- `anthropic-managed-agents-environment-id`

They identify the session that the call serves, that session's agent, and that session's environment. Because `ANTHROPIC_BASE_URL` names your gateway, the headers go there. No setting turns them off. Under any other inference provider, the server never sends them.